The new marketing coordinator at a landscaping firm has been told to get Claude making materials that look like the company's own. She wants to know what order to do things in. Moda's listing in the Claude marketplace gives a short sequence for its plugin: "Connect Moda, add your brand, and create." First she connects Moda to Claude. Next she adds the firm's brand, since the plugin is meant to produce on-brand work. With those two steps done, she asks Claude for a design, for example a one-pager about spring services or a flyer for a local event. The brand step comes before the requests, so the designs Claude creates on Moda's canvas have the company's brand to follow.